OAuth on each MCP server is one of three server and network controls that an organization must apply when it runs an MCP tunnel in Claude Enterprise. The tunnel does not authenticate to the MCP servers, so each server has to require sign-in. The second control is limiting every MCP server to the tools its purpose requires. The third is restricting network access to the proxy and to the MCP servers.